`external_key.failed` and `external_key.recovered`, the events for customer-managed encryption keys (CMEK) in Claude Platform organization webhooks (beta), shouldn't be your only signal of key trouble. Add alerts on the three Messages API errors `cmek_key_disabled`, `cmek_key_network_blocked` and `cmek_key_unreachable`, and catch up on missed events at a regular interval. Once you fix a key, validate it again and repeat the workspace checks. Waiting for `external_key.recovered` is unreliable because it might not arrive.